A backend developer at a fintech startup keeps a shared HTTP client with default headers. He is adding a call that reads a Slack workspace's Claude Tag settings and wants to know which headers belong on it.

Get Slack Workspace, at `GET /v1/organizations/claude_tag/slack_workspaces/{id}` in the Claude API, is a beta endpoint. It accepts two optional headers: `anthropic-version`, a string, and `anthropic-beta`, an array of beta names. Anthropic's example request sends these values:

```
anthropic-version: 2026-10-21
anthropic-beta: experimental-claude-tag-2026-10-21
```

He can set both on this request to match the example exactly. The same example authenticates with an `Authorization: Bearer` header carrying the API key, so his client sends that header alongside the version and beta values.